**`maxTurns` and `max_turns` in the Claude Agent SDK**

`maxTurns` (TypeScript) and `max_turns` (Python) bound how many turns an agent takes before it stops. The setting is the recommended way to plan around a known limitation of the Claude Agent SDK: it has no top-level session timeout. The bound is counted in turns, and a self-hosted deployment should account for the missing timeout in its design.